**Q: I've read enough lists of prompt tips. Is the prompting part of the "Claude with Amazon Bedrock" course just more of those?**

No, testing has a large place in it. The "Prompt engineering" module of this Claude Academy course runs for 6 lessons and has three areas of focus: prompting strategies, evaluation frameworks and systematic testing approaches. Only the first of those resembles the advice you have been reading. The other two deal with checking whether a prompt works. One stated outcome of the course is that you can build and evaluate prompts using structured approaches, so writing a prompt for Claude and assessing it are taught together.